Onboarding to Claude Managed Agents, Anthropic's hosted agent service, can be driven by a web page in place of the standard interview about what the agent should do. The named page stands in for the interview and does not merely add to it. To onboard this way, a user puts the page's address directly after the subcommand:

```
/claude-api managed-agents-onboard https://...
```